`Pathname("data.csv")` is the form of value passed to the `file:` keyword of `client.beta.files.upload`, the Ruby SDK's beta method for uploading a file that Claude Managed Agents will use. The script loads it with `require "pathname"` first. The upload returns an object whose `id` identifies the stored file, and that `file.id` is what later attaches the file to a session.

```ruby
require "pathname"

file = client.beta.files.upload(file: Pathname("data.csv"))
puts "File ID: #{file.id}"
```